**Q: I keep hand-creating the same trio for each React component: the component, its test and its story. Could a Claude Code skill stamp those out from templates?**

The `new-component` example in the skills reference of the claude-code-setup plugin is built for that chore. It scaffolds a new React component together with tests and a Storybook story, each generated from its own template file:

```
.claude/skills/new-component/
├── SKILL.md
└── templates/
    ├── component.tsx.template
    ├── component.test.tsx.template
    └── component.stories.tsx.template
```

Two placeholders handle naming, and SKILL.md tells Claude how to fill them:

```
Replace {{ComponentName}} with the PascalCase name.
Replace {{component-name}} with the kebab-case name.
```

Because the frontmatter includes `disable-model-invocation: true`, only a user can start the skill, and Claude does not invoke it automatically.